Longer sandbox startup in a Claude Managed Agents (beta) session is one effect of mounting more skills, the reusable resources that give an agent specialist expertise. Context window usage also rises modestly with every skill added, owing to its instructions and metadata. The recommended practice is to limit each agent's attached skills to those needed for that agent's task.